`share-content-change`, `share-content-dimension-change` and `share-privilege-change` are screen-share events of the Zoom Video SDK for Web, in addition to `active-share-change`. The first fires when shared content changes, for example when the user switches windows, and supplies `payload.userId`. The second supplies `payload.width` and `payload.height`, which help with resizing the container. The third supplies `payload.privilege`.

```javascript
client.on('share-content-change', (payload) => {
  console.log('Share content changed for user:', payload.userId);
});
client.on('share-content-dimension-change', (payload) => {
  console.log('Share dimension:', payload.width, 'x', payload.height);
});
client.on('share-privilege-change', (payload) => {
  console.log('Share privilege:', payload.privilege);
});
```